**`numFiles` and `numMatches` in `Grep` count mode (TypeScript Agent SDK)**

`numFiles` and `numMatches` are fields of `GrepOutput`, the result of the `Grep` tool in the TypeScript Agent SDK. When `mode` is `"count"`, both are totals over the full result set. Earlier releases behaved differently: before Claude Code v2.1.208, a `head_limit` or `offset` that truncated the listed entries also truncated these two totals.

```typescript
numFiles: number;
numMatches?: number;
```